While building a status panel for a support-ticket summarizer, a developer hits two puzzles in the Claude API's responses. The leftover token counts always end in three zeros, and her code crashes when it tries to read the refill value as a number of seconds.

Both come from the header formats. Token `-remaining` headers, such as `anthropic-ratelimit-input-tokens-remaining` and `anthropic-ratelimit-output-tokens-remaining`, are rounded to the nearest thousand. The panel should present them as approximate, and the code shouldn't expect exact token arithmetic between calls.

Every `-reset` header, including `anthropic-ratelimit-requests-reset` and `anthropic-ratelimit-tokens-reset`, is a time in RFC 3339 format, so it needs a timestamp parser. It marks when that limit is fully replenished. The header measured in seconds is `retry-after`, which says how long to wait before retrying a request.